**Q: My team uses Claude through Google Cloud, the Anthropic managed option. What credential goes in the Authorization header when I delete a vault?**

A Google access token. The documented curl example for the beta Delete a Vault endpoint on Google Cloud (Anthropic managed) doesn't use an Anthropic API key; it gets the bearer token from `gcloud`:

```bash
-H "Authorization: Bearer $(gcloud auth application-default print-access-token)"
```

Send that header with a `DELETE` request to:

```
https://claude.googleapis.com/v1/projects/$ANTHROPIC_GOOGLE_CLOUD_PROJECT/locations/global/workspaces/$ANTHROPIC_GOOGLE_CLOUD_WORKSPACE_ID/invoke/v1/vaults/$VAULT_ID
```

The example also includes `anthropic-version: 2026-10-21` and `anthropic-beta: managed-agents-2026-04-01`. On `api.anthropic.com`, the same header carries `$ANTHROPIC_API_KEY` instead.